A repository administrator is wiring GitHub Actions to AWS for Anthropic's Long-Horizon Coding Agent Demo and needs to know which credentials the workflows expect. Five secrets go under Settings > Secrets and variables > Actions > Secrets. Two identify an IAM user: `AWS_ACCESS_KEY_ID`, the access key for GitHub Actions, and `AWS_SECRET_ACCESS_KEY`, its secret key. The other three are IAM role ARNs, each for a separate job:

- `AWS_AGENTCORE_ROLE_ARN` is for invoking AgentCore, the AWS Bedrock service that runs the agent.
- `AWS_PREVIEW_DEPLOY_ROLE_ARN` is for deploying previews.
- `AWS_INFRA_DEPLOY_ROLE_ARN` is for deploying CDK infrastructure that the agent itself writes.

She does not invent these ARNs. All three are outputs of the CDK deploy, which `make deploy-infra` performs.